**First draft from Claude Cowork was fine but not great. What are the easy ways to get a better one?**

Two adjustments help with content drafts.

The first is to add an example to match. Drop a piece you like into the working folder, the folder you pointed Claude at, and Claude matches your structure and voice.

The second is to ask for options. Add this to the prompt:

```
draft three versions with different angles
```

Then pick the version that works best. The example helps when you already know what good looks like, and the three versions help when you would like to choose among angles.